A trivia game calls the Claude API straight from the player's web page to generate questions. Each call returns a 401, and the developer has already swapped in two fresh API keys with no effect. The error message begins:

```
CORS requests are not allowed for this Organization
```

The credential is not the problem here. Browsers add an `Origin` header to the request, and a setting on the organization or workspace blocks requests sent directly from a browser. The status is the one normally used for `authentication_error`, which is why new keys looked like a plausible fix.

No change to the browser request resolves this 401. The developer has to send the Claude API request from their own back end: the web page asks the game's server for a question, and the server calls the Claude API and passes the result back.